Ingrid manages a hardware store and suspects that her records contain mistakes that could spoil a reorder plan. Before any math, the inventory-planner skill in Anthropic's Small Business plugin runs five data quality checks and reports what they find:

1. Negative stock, which is real in most systems, means the count is wrong and is flagged.
2. Items with sales and no stock record, or stock and no sales record.
3. Duplicate SKUs with different names.
4. A history window shorter than 28 days. The skill says so, because the 28-day velocity, or selling rate, will not be reliable.
5. Zero-sales stretches that coincide with zero stock.

Ingrid receives the findings of all five checks, including any negative counts flagged among her items.